**Why channel guidance doesn't replace workspace guidance**

Suppose a Slack workspace stores "Reply in English." and one of its channels stores "Keep answers short.", with nothing in the organization's Slack defaults. Both texts apply, the broader one first and a blank line separating them:

```
Reply in English.

Keep answers short.
```

Had no level stored text, the result would be `null`. This joining behavior belongs to the `instructions` setting of the Claude Tag API, which is in beta for Claude Enterprise organizations only.